**`signature` and the checks that use it**

The `signature` on a Claude API `thinking` block holds three items: the model that produced the block, the conversation record, and the previous thinking block. When a client replays the block in a later request, the API asks whether the current model reads blocks from the recorded model (the model check), then whether the preceding conversation is unchanged (the prefix check). The request's own `model` field is not part of the conversation record.